**I've written a custom Claude Code agent, and every time I use it I type the same opening message to get it going. Can the agent definition send that for me?**

It can. Claude Code 2.1.83 (March 25, 2026) let agents declare `initialPrompt` in their frontmatter, the metadata block at the top of the agent's definition. Declaring `initialPrompt` auto-submits a first turn, so the opening message goes in without you typing it. Move your usual kickoff text into that field, and run `claude --version` to confirm you have 2.1.83 or later.